**Worked example: porting a memory archiving script between SDKs**

A team has a Python script that archives an old note in a Claude Managed Agents memory store (beta), the feature that persists path-addressed memories across agent sessions. The script moves the note by changing its `path`:

```python
client.beta.memory_stores.memories.update(
    mem.id,
    memory_store_id=store.id,
    path="/archive/2026_q1_formatting.md",
)
```

The move is an ordinary call to `POST /v1/memory_stores/{memory_store_id}/memories/{memory_id}`, which modifies a memory by ID. The same request can carry new `content`, alone or alongside the new path. Porting therefore means finding each language's update method.

In Go and C#, the method is `client.Beta.MemoryStores.Memories.Update()`, and the fields are capitalized as `Path` and `Content`. TypeScript writes `client.beta.memoryStores.memories.update()`. Java chains calls as `client.beta().memoryStores().memories().update()`, and Rust does the same in snake case with `client.beta().memory_stores().memories().update()`. PHP uses `$client->beta->memoryStores->memories->update()`, Ruby shares Python's method name, and the shell equivalent is `ant beta:memory-stores:memories update`.

After archiving, the team wants a replacement note. They add it with the create operation, which makes a memory at a given path and does not overwrite an existing one. Here Go and C# diverge: Go creates with `client.Beta.MemoryStores.Memories.New()` and reads with `client.Beta.MemoryStores.Memories.Get()`, while C# uses `client.Beta.MemoryStores.Memories.Create()` and `client.Beta.MemoryStores.Memories.Retrieve()`. The other SDKs end in `create()` and `retrieve()`, and the CLI offers `create` and `retrieve` subcommands under `ant beta:memory-stores:memories`.